`request_model` is the helper that calls Claude in the Rust version of the Model Context Protocol (MCP) "Build an MCP client" tutorial. Each time it runs, it reads `ANTHROPIC_API_KEY` from the environment. It then sends the conversation history as a JSON POST to Anthropic's `/v1/messages` endpoint, with the key in the `x-api-key` header and the API version in the `anthropic-version` header.

```rust
let api_key = std::env::var("ANTHROPIC_API_KEY").context("ANTHROPIC_API_KEY is not set")?;

let response = self
    .http
    .post(format!("{}/v1/messages", base_url.trim_end_matches('/')))
    .header("x-api-key", api_key)
    .header("anthropic-version", ANTHROPIC_VERSION)
    .json(&request)
    .send()
    .await
    .context("Anthropic request failed")?;
```